**What changes when chat and Cowork share a conversation**

A person can't branch a conversation from an earlier point, can't use **Add from GitHub**, and won't find Dispatch, which is retired. An incognito chat still opens, though without file creation or code execution. Search finds chats and new conversations but skips older Claude Cowork tasks, which remain listed by name in **Recents**, or in **Library** with the new look. These five differences are the limits of the unified Claude experience, available on Pro, Max, and Ultra plans and on Team and Enterprise plans with **Chat and Cowork unified** enabled.